**Zoom meeting `type: 8`**

Meeting `type: 8` stands for a recurring Zoom meeting with a fixed time, according to the meeting lifecycle example in the Zoom plugin (`partner-built/zoom-plugin` in Anthropic's knowledge-work-plugins GitHub repository). Alongside the type, the request body carries a `start_time`, a `duration` and a `recurrence` object, which defines the repeat schedule. The sample is a series called "Weekly Team Sync", sent to the Zoom REST API through `createMeeting`, the example's helper for creating meetings.

```javascript
const recurringMeeting = {
  topic: 'Weekly Team Sync',
  type: 8,  // Recurring with fixed time
  start_time: '2025-03-15T10:00:00Z',
  duration: 30,
  recurrence: {
    type: 2,  // Weekly
    repeat_interval: 1,
    weekly_days: '1,3,5',
    end_times: 20  // 20 occurrences
  }
};

const meeting = await createMeeting(accessToken, recurringMeeting);
```